The tool runner in the Anthropic Java SDK runs an application's tools and sends their results to Claude on the application's behalf. It is the alternative to a hand-written loop, in which the developer's code checks the stop reason, executes each requested tool, appends the results and calls the API again. The tool runner is the one to use unless the application needs custom control over tool execution.